**Two calls are waiting in a Managed Agents session: permit one, refuse the other**

Picture a Claude Managed Agents session holding two tool calls for approval, a test run you accept and a file deletion you do not. Each call needs its own answer, and several answers can travel in a single `events` request. Copy the `sevt_...` ID from each triggering tool-use event, choose allow or deny, and send both as `user.tool_confirmation` events.

```json
{ "type": "user.tool_confirmation", "tool_use_id": "sevt_run001", "result": "allow" }
{ "type": "user.tool_confirmation", "tool_use_id": "sevt_del002", "result": "deny", "deny_message": "Keep that directory" }
```